Telling an endpoint or connection problem from a failure inside Anthropic's systems comes down to the category on each logged Inference hooks failure: `webhook_error` for the first, `relay_error` for the second. Claude Enterprise administrators should look soon, because only the latest 10 failures are kept and they disappear once an hour has passed since the last. Beside the category are the error type and when it happened, with no endpoint URL or request content. This log is the **Recent errors** list on the Inference hooks settings page.